A citation in an AI-drafted brief can come from four kinds of places, and each gets its own tag. One pulled through a legal research connector shows the tool: `[Westlaw]`, `[CourtListener]`, `[Trellis]`, `[Descrybe]`, or the MCP tool name. One supplied by a partner or senior associate reads `[user provided]`. A web-search result reads `[web search — verify]`, and anything recalled from training data reads `[model knowledge — verify]`. Anthropic's brief-section-drafter skill, in the claude-for-legal litigation-legal plugin, requires Claude to tag every citation this way.